**Giving Claude access to the web, with limits**

For up-to-date information from the web, Claude Platform provides a server tool called the web search tool. For the complete text of a page or PDF whose URL is known, it provides another, the web fetch tool. With either one, Claude can write and execute code to sift the material ahead of its entry into the context window, a capability named dynamic filtering. Limiting the two tools to certain sites, or keeping them away from others, is done with allowed or blocked domain lists known as web domain restrictions.